The Claude API offers per-message effort in beta for the Messages API on ten models. The feature lets a `role: "system"` message with `output_config.effort` set a new effort level mid-conversation. Supported models are Claude Fable 5.2, Claude Mythos 5.2, Claude Fable 5.1, Claude Mythos 5.1, Claude Opus 5.6, Claude Opus 5.5, Claude Opus 5, Claude Sonnet 5.6, Claude Sonnet 5.5 and Claude Haiku 5.5.